Lena maintains the script that hands out model tokens to her team's Claude Desktop installs. To stop long remote jobs from failing while laptops sleep, she raised `inferenceCredentialHelperTtlSec`, and nothing improved.

That key sets how long Claude Desktop caches the credential helper's output on the device, not how long the token stays valid. In an SSH remote session, the Claude Code engine on the host needs a token that itself outlives the turn, meaning Claude's work until it finishes responding.

If her provider or gateway allows it, Lena should have the helper issue a token lasting for the longest turn plus at least `inferenceCredentialHelperTtlSec`. This is preferred to a static key because the token still expires. It does go against the advice to prefer short-lived tokens, since a copy taken from the host works until expiry or revocation.